**Context management without custom orchestration**

A team building a long-running agent does not have to construct orchestration infrastructure in order to summarize long conversations, clear stale tool output or keep notes between sessions. Anthropic's API supports each of these directly. For summarizing the window, the feature is server-side compaction. For clearing old tool results, the place to look is context editing, since tool-result clearing is included there. For persistent note-taking, the feature is the memory tool.